Declaring computer use on the Claude API with a bare `{"type": "computer_toolset_20260801"}` entry makes 17 actions available to Claude at once. These are the toolset's member tools, and none is off by default, not even `zoom`. When an application wants to withhold one, it names that member in the entry's optional `configs` map and sets `enabled` to false:

```json
"configs": {"zoom": {"enabled": false}}
```